**Nullable response fields and their default in Python**

Some properties on API response objects may be null, and Python represents that absence with `None`. Those nullable response properties were given `None` as a default value on 2024-01-08 in Anthropic's Python library. The release responsible was anthropic-sdk-python 0.9.0, which came between 0.8.0 (2023-12-19) and 0.10.0 (2024-01-18) of the Anthropic Python SDK.